"Evals for taste: Hill-climbing a slide-generation agent", a Code w/ Claude 2026 session, has a description that traces two stages of an eval (evaluation) system. First, a rubric-driven, replayable system was built from real user projects. It then evolved into what the description calls a "dev flywheel", short for development flywheel, which was powered by real user dissatisfaction signals.